**Score-selected train slice**

A score-selected train slice is a hill-climbing mistake in which the eval cases given to the analyzer are chosen for low baseline scores. The analyzer, which reads transcripts and proposes changes to a Claude-powered app, then sees only pathological cases and tunes for the tail. Those cases also regress toward the mean when run again, so their scores tend to rise regardless of the change. The mistake has a recognizable signature: a healthy gain on train while the held-out test set stays flat.